**Q: Anthropic's Small Business plugin has twelve command flows, so I expected twelve command folders. Is one missing from my copy?**

Nothing is missing. The plugin has eleven command folders: `/report-pack`, `/pay-the-bills`, `/restock`, `/grow-pipeline`, `/marketing-monday`, `/reactivate`, `/plan-payroll`, `/close-month`, `/tax-prep`, `/monday-brief` and `/call-list`.

The twelfth flow is the scheduled inquiry chain. It lives inside the `speed-to-lead` skill rather than in a folder of its own. Its gate, meaning the connectors it needs in order to start, matches that skill's gate, which the plugin's connector map gives for this chain as HubSpot + Gmail.